**Forum Thread: "I edited `runner.Params` but the email was still sent"**

**Question.** I use the beta tool runner (`BetaToolRunner`, `toolrunner` package) in the Anthropic Go SDK. When Claude asks for `send_email` with an address my user rejects, my loop changes `runner.Params`. The email goes out regardless. Is this a bug?

**Accepted answer.** No. Changes to `runner.Params` apply to requests that come afterwards. The call you wanted to stop had already been requested, and the Go runner always executes requested tools, then appends the assistant message and the results. Nothing in your loop can refuse it.

Move the decision into the handler, the function you pass when creating the tool, and make it the first thing that happens. `approved` and `sendEmail` are your functions:

```go
type SendEmailInput struct {
    To string `json:"to" jsonschema:"required"`
}

sendEmailTool, err := toolrunner.NewBetaToolFromJSONSchema("send_email", "Send an email",
    func(ctx context.Context, input SendEmailInput) (anthropic.BetaToolResultBlockParamContentUnion, error) {
        if !approved(input.To) {
            return anthropic.BetaToolResultBlockParamContentUnion{}, fmt.Errorf("denied by the user: %s", input.To)
        }
        if err := sendEmail(input.To); err != nil {
            return anthropic.BetaToolResultBlockParamContentUnion{}, err
        }
        return anthropic.BetaToolResultBlockParamContentUnion{
            OfText: &anthropic.BetaTextBlockParam{Text: "sent to " + input.To},
        }, nil
    },
)
```

**Follow-up from the asker.** My `approved` prompts on the terminal and caches answers in a map. Can I use it as is?

**Reply.** Not yet. If Claude requests several emails in one turn, those handlers run concurrently and reach `approved` together, so it must be safe to call in parallel. One approach is to guard the prompt and the map with a `sync.Mutex`. While you are in that code, confirm that `MaxIterations` is still set, because it is what bounds the loop.